Microsoft Foundry (hosted on Azure) offers preserved thinking through the Messages API for Claude Opus 5.5, Claude Sonnet 5.6, Claude Sonnet 5.5, and Claude Haiku 5.5 only. Preserved thinking determines which thinking blocks from earlier turns Claude can use when your code sends them back. This set is narrower than the one on Microsoft Foundry (hosted on Anthropic), which covers all nine supported models.